**What fields does a memory version response have?**

*Writing a parser for Bedrock's Retrieve a Memory Version call. What does a 200 body look like?*

Here is the example 200 response for this beta Claude API endpoint on Amazon Bedrock:

```json
{
  "id": "memver_011CZkZBJq5dWxk9fVLNcPht",
  "content": null,
  "content_sha256": "ba7936d94c84d948a2232088f78228f175df6a8353b2d5bc9228eee5794a0024",
  "content_size_bytes": 28,
  "created_at": "2026-03-15T10:00:00Z",
  "created_by": {
    "session_id": "sesn_011CZkZAtmR3yMPDzynEDxu7",
    "session_thread_id": "sthr_011CZkZVWa6oJjw1rgXZpnBt",
    "tool_use_id": "sevt_011CZkZHLu7fYzm1hXNPeRjv",
    "type": "session_actor"
  },
  "memory_id": "mem_011CZkZ9X2dpNyB6YbtxvB6e",
  "memory_store_id": "memstore_01Wf3kQ8tZxB2mVr7HcJ4aNd",
  "operation": "created",
  "path": "/preferences/formatting.md",
  "redacted_at": null,
  "redacted_by": null,
  "type": "memory_version"
}
```

The top-level fields are `id`, `content`, `content_sha256`, `content_size_bytes`, `created_at`, `created_by`, `memory_id`, `memory_store_id`, `operation`, `path`, `redacted_at`, `redacted_by`, and `type`, which is `"memory_version"`. Your parser should accept `null` for `content`, `path`, `content_size_bytes`, and `content_sha256`, because a redacted version returns those four fields as `null`.